Unified Claude is the name for a single experience that brings chat and Cowork together. The two are combined, so a person using unified Claude has both chat and Cowork in one experience. For organizations adopting it, Claude Academy offers a collection titled "Move your organization to unified Claude," which leads Enterprise Owners, admins and security teams through four stages from first read to full rollout.